Analysts at Ngozi's company investigate security incidents for small clinics. They use Claude during the investigation, review the results themselves, and send each clinic a finished report. The clinics never type a prompt or see Claude's raw output.

In Anthropic's Cyber Verification Program (CVP), which gives verified security professionals fewer interruptions from Claude's cyber safeguards, this arrangement is a managed service: staff use Claude to do security work for a customer, who receives only finished deliverables reviewed by staff. It is external use, so it needs its own approval after the company is approved for a CVP tier. Applications are being accepted in the Verification Portal (portal.anthropic.com/programs). Ngozi should describe how the service runs, who operates the model, and what customers receive, and provide a security contact plus the name and title of the company officer who signs off.